**Q: All I have is the address `https://example/sse` and the Python SDK. What's the whole request that lets Claude Opus 5.6 use the tools there?**

Use the MCP connector, the beta Messages API feature in which Anthropic connects to a remote MCP server for you:

```python
client.beta.messages.create(
    model="claude-opus-5-6", max_tokens=1024,
    betas=["mcp-client-2025-11-20"],
    mcp_servers=[{"type": "url", "url": "https://example/sse", "name": "example-mcp"}],
    tools=[{"type": "mcp_toolset", "mcp_server_name": "example-mcp"}],
    messages=[{"role": "user", "content": "Which orders are still open?"}],
)
```

`model`, `max_tokens` and `messages` work as usual. The MCP-specific pieces are the beta namespace with the flag in `betas`, the server definition in `mcp_servers`, and the `mcp_toolset` entry that repeats the server's name. For multi-turn code on Claude Opus 5.6, pin the tool list by sending beta `mcp-client-2026-09-15` instead, where your platform offers it.